**One of our Slack channels shows "legacy Claude in Slack" in the admin page. How do I get it onto Claude Tag?**

Change its version setting. Go to **Claude's access > Channels** at `claude.ai/admin-settings/claude-tag?access=channels`, open that channel's page, select the **Advanced** tab, and set **Claude Tag version** to **New**. The same steps work for a whole workspace that is still on Legacy, which is the earlier Claude in Slack. If the channel inherits its setting, make the change on the **Advanced** tab of its workspace's page instead.

Check the **Slack** page too, because its row never displays that marker. Team plan organizations that have the single **Respond in channels** switch have no **Claude Tag version** controls and nothing to migrate.